# The Shape of the Claude Files API

Anthropic's Claude API groups file handling under the path `/v1/files`. Five operations make up this group, built from three paths and three HTTP methods:

```
POST   /v1/files                      Upload File
GET    /v1/files                      List Files
GET    /v1/files/{file_id}/content    Download File
GET    /v1/files/{file_id}            Get File Metadata
DELETE /v1/files/{file_id}            Delete File
```

The shortest path, `/v1/files`, serves two operations, and the method tells them apart. Sending POST to it uploads a file, while sending GET to it lists files.

The remaining three operations address one file, named by the `{file_id}` placeholder in the path. A GET request to `/v1/files/{file_id}` returns the file's metadata, and a DELETE request to that same address removes the file. Adding the suffix `/content` changes what a GET returns: `/v1/files/{file_id}/content` downloads the file's content instead of its metadata. Both reads use GET, so the suffix is the only difference between them.

Three error codes are documented for the Files API, each identified by an `error_code` string and paired with an HTTP status. Two of them share status 400, namely `file_not_downloadable` and `storage_quota_exceeded`. The third, `file_expired`, comes with status 404. Because 400 covers two separate conditions, the status number cannot distinguish them, and a client has to read `error_code` to know which one occurred.